Copying a digest from the registry can lead to an outdated Claude Enterprise MCP tunnel release that still looks verified, because cosign's signature check also accepts older releases that were signed. The way to avoid this is to fill in the chart version and the three `sha256:` digests (chart, gateway, client) from the MCP tunnel releases page. That page is also where a new `--certificate-identity-regexp` value appears if the signing identity ever changes.